**I'm studying how Anthropic's commerce-agents repo lays out its prompts for caching. Where do the cache breakpoints go, and where does context that changes per request end up?**

Both decisions are made in `prompt_assembly.py`, part of the shared `commerce_common` package in anthropics/commerce-agents. Cache breakpoints go in three places: the static system block, the tool array and the newest persisted message. The position of per-request context depends on the model. It is placed in a system message after the user's message each turn, or, on earlier models, in a second system block. The module also holds the clock for that per-request context.